**One column for quality, others for time, cost and tokens**

A results row from an eval of a Claude-powered app should let a reader see the quality grade and, next to it, how long the turn took, what the call cost and how many output tokens it used. Merging those numbers into the grade is the thing to avoid. They are also not optional for some graders: whatever judges quality, all cases get them. These measurements kept beside the score are called side-channel metrics.